# Which workspaces should use the key? Choosing CMEK policy conditions on Claude Platform on AWS

On Claude Platform on AWS, the AWS KMS key policy of a customer-managed encryption key (CMEK) has two statements for the service principal `aws-external-anthropic.amazonaws.com`. One covers `kms:Encrypt`, `kms:Decrypt`, and `kms:GenerateDataKey`, and the other covers `kms:DescribeKey`. Their conditions decide which workspaces can use the key. In the sample policy, the crypto statement has both entries below, and the describe statement has only `ArnLike`:

```json
{
  "StringEquals": {
    "kms:EncryptionContext:anthropic:compartment_uuid": ["<COMPARTMENT_UUID>"]
  },
  "ArnLike": {
    "aws:SourceArn": "arn:aws:aws-external-anthropic:*:<AWS_ACCOUNT_ID>:workspace/*"
  }
}
```

**Every workspace in the AWS account should be able to use it.** Remove the `StringEquals` entry. Leave `ArnLike` in place.

**Only chosen workspaces should encrypt and decrypt.** Put each workspace's compartment ID in the `StringEquals` array. The sample policy takes this approach.

**Only chosen workspaces should make any call, including `kms:DescribeKey`.** Change the `aws:SourceArn` value in both service principal statements to a JSON array of full workspace ARNs. With this option, `StringEquals` becomes optional. Each ARN follows this pattern:

```text
arn:aws:aws-external-anthropic:<REGION>:<AWS_ACCOUNT_ID>:workspace/<WORKSPACE_ID>
```

The two list-based options use different identifiers. The `StringEquals` array holds compartment IDs, while an ARN ends in the workspace ID, which begins with `wrkspc_`. A compartment ID does not belong in the ARN.

Both list-based options share one rule: every list has to contain all workspaces that the key is already attached to. If the key serves two workspaces and you are adding a third, the updated list names all three.